**A shell script that needs two Claude betas**

A script that runs the Claude Platform CLI may need a pair of experimental Claude API features on the same command. It can join the beta names into one comma-separated value, or it can give each name its own argument. The CLI accepts either through its `--beta` flag: the joined style is `--beta feature1,feature2`, and the one-name-per-flag style is `--beta feature1 --beta feature2`.